# Code review: a hand-rolled assertion validator

A pull request adds Enterprise Managed Auth (Claude Team and Enterprise plans) to a connector's authorization server. The server must validate the identity assertion, a signed JWT that Claude exchanges for an access token. The Python under review works on the already decoded `header` and `claims`:

```python
if not claims["iss"].startswith("https://identity.anthropic.com"):
    reject()
if header["alg"] not in ("ES256", "RS256", "HS256"):
    reject()
if claims["exp"] + 300 < now:
    reject()
```

**Issuer.** The prefix test is the most serious bug. Claude issuer URLs vary only in their path, so this line lets in users from other customers. Compare the whole URL, path included, as an exact string against the workspace's trusted issuers, and do it ahead of any key fetch.

**Algorithms.** Drop HS256. Only ES256 and RS256 are acceptable; `none`, HMAC algorithms and everything else must be refused. Nothing here looks at the `typ` header either. It has to be `oauth-id-jag+jwt`, and if the library skips it, the check is yours.

**Time.** Five minutes of leeway is too much, since the ceiling for clock skew is 60 seconds. Also refuse an `iat` in the future.

**Replay.** Missing entirely. Each `jti` from an issuer is good once. Store it until `exp` plus the skew, and reject when `jti` is absent or can't be checked.

**Keys.** The author's description says that one key is hard-coded, with a fallback to a key URL from the JWT header. Remove both. Read `issuer` and `jwks_uri` directly from `<iss>/.well-known/openid-configuration` (a Claude issuer's version isn't a complete OpenID Connect configuration), require `issuer` to equal `iss`, cache the key set per the response headers, and reload it on an unknown `kid`.

**Signature verification.** The author plans to add a custom routine next. Use the authorization server product's JWT validation or its vendor's library instead.